Spring cleaning at a tabletop-game publisher includes a pull request that deletes the old-format branch from the tool checking Anthropic access records. The author reasons that the newer format has replaced it.

Older records were never converted, so the branch must stay. In Claude Platform's Access Transparency transparency log, a beta feature read via the Compliance API, each event is written once as a leaf: a version byte followed by canonical JSON. A written leaf never changes, never gets re-hashed, and keeps its version permanently. An organization's log can therefore contain `0x01` leaves and `0x02` leaves together.

The format evolves by addition. A new field, a new event type or a changed rule ships under a new version byte, leaving existing leaves as they are. For the publisher, events committed as `0x01` leaves still verify only against an entry rebuilt with the `0x01` byte, so support for `0x02` goes alongside the old code.